**"The configuration can't be used" after a small edit**

On Monday morning, several analysts tell Priyanka at the help desk that Claude Desktop on 3P says its configuration can't be used. The only recent change was a new argument for the token script: someone added `%USERNAME%` to the list.

The cause is a rule on `inferenceCredentialHelperArgs`, the JSON array of arguments for the credential helper, which is the executable that prints the app's inference token. An entry cannot be empty, and it cannot contain a double quote (`"`), a percent sign (`%`), or a control character. If any entry breaks these rules, Claude Desktop does not run the helper, and it tells the user that the configuration can't be used until the entry is fixed.

Priyanka has the entry with percent signs removed, and she checks the remaining entries for empty strings, double quotes and control characters.